An "open, welcoming, diverse, inclusive, and healthy community" is what members, contributors and leaders promise to work toward through how they act and interact. They also promise that taking part will be free of harassment for everyone. That holds whatever a person's race, religion, nationality, ethnicity, age, body size, personal appearance, visible or invisible disability, sex characteristics, gender identity and expression, sexual identity and orientation, education, level of experience or socio-economic status. Both promises appear under the heading "Our Pledge" in the Code of Conduct of the anthropics/claude-tag-plugins repository on GitHub.